`diligence-issue-extraction`, a skill in the corporate-legal plugin of Anthropic's claude-for-legal repository, sets out limits on its own role. It applies the materiality threshold but does not make the materiality call on close cases, leaving the borderline to a human. It also does not negotiate reps and warranties (the deal's representations and warranties); its job is to produce the findings that inform them.